Paying more in exchange for quicker output is a trade that Claude Platform offers on some models. The gain reaches as high as 2.5x in output speed, and the price is a premium rate. A developer whose users are waiting on long responses might want this trade, but should first confirm that the chosen Claude model is among the supported ones. The feature that offers it is called fast mode.